Some choices in a Claude Enterprise deployment are difficult to reverse once made, so an administrator checks them before walking stakeholders through the plan at kickoff. The check passes when a choice is settled, or when an owner holds it along with a date by which it will be decided. It applies to retention, the group mapping, the number of organizations the company runs, and domain claiming, which are known as the four hard-to-undo settings.